**Q: My LLM gateway refuses a request with a `400` and sets `x-should-retry: false`, yet Claude Desktop on 3P sends it again. Shouldn't that header stop retries?**

It doesn't stop these. In Claude Desktop 18.19841.1 or later, on any model, a `400` or `422` with only your gateway's own text can lead to two more requests: the first unchanged, the second without the earlier thinking blocks. This can happen when the refused request carries thinking blocks, even when the response carries `x-should-retry: false`.

One example is a refusal by your gateway's content filter that lacks the `dlp_request_denied` code. Another is a provider error that your gateway rewrote, such as the too-long error. For content refusals, answer `400` with `dlp_request_denied` in `error.details.error_code`, and the session doesn't resend the request.